A researcher who maintains her lab's analysis software keeps hesitating over whether a job is big enough to split among separate helpers. She would like numbers to go by.

Anthropic's guide to Claude Code offers a rule of thumb for subagents, the isolated Claude instances that work in their own context windows and return only results. When a task requires exploring ten or more files, or involves three or more independent pieces of work, that is a strong signal to direct Claude toward subagents. Either condition is enough. Exploration on that scale would otherwise stay in the main context window, slowing responses and raising token costs, and independent pieces can run in parallel and generally finish sooner. If her job means reading twelve files, or making four unrelated fixes, she can simply ask Claude to use subagents.